Sending a signature request, retrieving it later and canceling it if needed are all tasks that one Claude marketplace extension supports. The same extension uploads documents on demand, converts Markdown to PDF, gives access to user profiles and lets a user look through workspaces. These capabilities belong to Lumin, whose listing describes its handling of signature requests as running "from start to finish".